Long answers from a structural-engineering report assistant end mid-sentence on Claude Opus 5.6. The developer had capped output at roughly the length of a finished report, which seemed generous, and she runs the model at `xhigh` effort.

The cap is `max_tokens` in the Messages API (`maxTokens` in Java and PHP, `MaxTokens` in C# and Go). On Claude Opus 5.6, thinking counts toward it. Reasoning and the visible report share one limit, so a low value can cut off a long turn.

The suggested starting points are 128,000 for agentic coding, or 64,000 for other work at `xhigh` or `max` effort. Report writing at `xhigh` is other work, so she starts here:

```json
"max_tokens": 64000
```

At those limits, she should also stream the response.